Luis, a transfer student catching up in Constitutional Law, now knows which topics his professor tends to test most. His outline, review cards and practice essays still treat every topic equally, and he wants them to reflect what he learned.

In the law-student plugin of Anthropic's claude-for-legal repository, results from the exam-forecast skill feed three other skills. With outline-builder, the forecast weights inform decisions about outline depth, so heavy topics get more depth. With flashcards, forecast-heavy topics get more cards generated. With irac-practice, the forecast topics serve as the subject areas for IRAC practice hypos, the hypothetical fact patterns a student analyzes for practice.

Each skill is invoked as `/law-student:<skill-name>`. Having run the forecast on his professor's past exams, Luis can carry the same weighting into all three kinds of study material.